Annotations on the stock chart of a single-company earnings preview rely on the company's past earnings dates inside the 12-month price window. Claude is told to save those dates at once in `/tmp/earnings-preview/earnings-dates.csv`, with columns ticker, earnings_date, call_name and source. A sample row:

```
D,2025-10-31,Q3 2025 Earnings Call,get_earnings_from_identifiers(identifier='D')
```

The function that returns them is `get_earnings_from_identifiers`, called in Phase 5 of `earnings-preview-single`, a skill in the S&P Global plugin of Anthropic's anthropics/financial-services repository.